An operations engineer plugs her own logging step into the Anthropic Ruby SDK's request path and sees several log entries for what she thought was one call. She also wants a failure inside her step to trigger another try. CLAUDE.md in `anthropics/anthropic-sdk-ruby` answers both points in its description of middleware, the code that wraps each request. Middleware runs per attempt inside the retry loop, so a retried call passes through it once for each attempt. It receives an immutable `APIRequest`, and it receives an `APIResponse` for every status, error statuses included.

To opt a failure into retries, middleware uses `Errors::RetryableError`, either raising it or wrapping it anywhere in the `cause` chain. She treats each log entry as one attempt and raises `Errors::RetryableError` for the failures she wants retried.